**Reading Zoom partner commerce data**

A Zoom partner's app may need to download the pricebook, fetch the product catalog, or pull invoices and billing documents, PDFs included, for a distributor or reseller. It may also read quotes, orders, deal registrations, campaigns, associated accounts, attached files, paid and trial subscriptions, and subscription changes. The classic OAuth scopes reference in the Zoom plugin (`anthropics/knowledge-work-plugins`) puts all of this read access to the Zoom Commerce API in one account admin scope, `zoom_commerce:read:admin`.